A developer who wants new code placed behind a feature flag can have Claude create the flag in line with the codebase's existing patterns and wrap the code in it. Once the flag exists, Claude can manage its targeting, rules, and progressive rollouts environment by environment. These abilities come from the CodeControl skills of the LaunchDarkly plugin in the Claude plugin marketplace.